Ravi leads a field-sales team and doesn't write code. IT messages him that an automated workflow has just given Claude new tools in his team's Slack channel, and he wants to confirm that before telling everyone.

The workflow used the Claude Tag API, which is in beta and available on Claude Enterprise plans, to attach a bundle to the channel. A bundle holds what Claude needs there, such as credentials for services and domain entries that allow or block hosts. Ravi can check the result from Slack itself. He starts a new thread in that same channel and asks:

```text
@Claude what can you access from this channel?
```

The thread should be a new one, and it should be in the channel that received the bundle. The developer who sent the attach request can run the same check.